Grouping Get Connector Usage results by product labels Office activity `office_agent` rather than giving separate product values for Excel, Outlook, PowerPoint and Word. To see how a connector was used in each of those applications, a Claude Enterprise administrator calling `GET /v1/organizations/analytics/connectors` opens the row's `office_metrics` object. Under its `excel`, `outlook`, `powerpoint` and `word` keys, `distinct_session_connector_used_count` gives the distinct Office Agent sessions that used the connector; it is approximate in date-range mode and can be null on aggregated rows.